The Notion connector in Claude Tag is a connection to Notion's HTTP API, with `api.notion.com` preset as its allowed website. It is not an MCP (Model Context Protocol) server. It is also not a personal connector that a member sets up on claude.ai. An admin adds it for Claude Tag under Organization settings, and it uses Claude's own credential.